An engineer at a solar installer wrote a tool that fetches a site report, made of a short note and a photo of the roof. Assuming that tools could only answer in text, he has been describing the photo in words. In the Claude API's beta Messages endpoint, the `content` of a `tool_result` block, which returns a tool's output, is not limited that way. It can be a plain string, or an array of blocks of six kinds: text, image, search result, document, `tool_reference` or `browser_state`. A `browser_state` block is allowed at most once per result, and only on a non-error result answering a browser toolset member call. His note and photo fit together in one array.

```json
{
  "type": "tool_result",
  "tool_use_id": "call_site_8",
  "content": [
    {"type": "text", "text": "South-facing roof, light shading."},
    {"type": "image", "source": {"type": "url", "url": "https://example.com/roof.jpg"}}
  ]
}
```